A platform engineer, Wei, has set up the Claude add-in in Outlook to run through his company's internal LLM gateway. A manager saw a friend's assistant post Teams messages from the same add-in and asks Wei to enable the hosted Microsoft 365 hookup.

He can't on this setup. When Claude for Outlook connects through a third-party platform, meaning an LLM gateway, Amazon Bedrock, Google Cloud Vertex AI, or Microsoft Foundry, the Microsoft 365 connector that Anthropic hosts isn't supported.

Wei can explain that connectors are separate from the add-in's own access to the mailbox. With that access, Claude reads the open email or event via Office.js and uses Microsoft Graph for thread retrieval, search, free/busy lookups, and move or flag operations. The add-in itself never sends mail or invites. Its drafts land unsent in Outlook's compose or appointment form, and the manager clicks Send.